**How to shape a user message for Claude in Python**

Text meant for Claude is wrapped in a Python dictionary with two keys: `role` says who is speaking and `content` holds what is said. The dictionary then goes inside a list, even when there is only one:

```python
messages = [
    {
        "role": "user",
        "content": "Hello, Claude",
    }
]
```

A list built like this is what the Anthropic SDK for Python accepts as the `messages` argument of `client.messages.create()`, alongside `max_tokens` and `model`.